**Q: I spent a while clicking around the Claude Console trying to work out our Access Transparency status, and I'm stuck. Who handles this?**

Your organization's Anthropic account representative does. Access Transparency records human access to your covered content by Anthropic personnel and delivers the events through the Compliance API Activity Feed. Three matters go through the representative: requesting the feature, finding out whether it is already enabled for your organization, and discussing the use case of a platform deployment that serves Claude to its own end users.

The feature is available to eligible customers, and your contract terms or the representative can settle eligibility. Note also that you can't turn Access Transparency off in the Claude Console or through the API.